`server.shutdown_delay` and `health.upstream_affects_readiness` each change what the readiness probe of a self-hosted Claude Managed Agents server reports. The first is a period after a stop signal in which the server keeps serving while the probe answers `not_ready`; it defaults to `0s` and can't exceed `5m`. The second, `true` by default, makes the probe answer `503` for as long as the inference provider, where the server sends model calls, rejects the server's credential.

```yaml
server:
  shutdown_delay: 30s
health:
  upstream_affects_readiness: true
```